**Where can I see the real reason my EFS stack failed?**

The CloudFormation deploy for our customer-owned bucket failed without a clear cause. What should I collect before asking Anthropic for help?

**Answer:** There are two places to look when setting up storage for Enterprise Frontier Safeguards (EFS, in beta). In the Claude Console, the **Create in AWS** step shows two read-only commands below the deploy command, and running them reveals the reason. Alternatively, open the stack's **Events** tab in the AWS CloudFormation console. If the cause still isn't clear, send all of the output to your Anthropic account team. Don't add `--debug` to any command while gathering it, because debug output can include your AWS session token.